**Rejecting a pending spend limit increase from the command line**

Two shell variables supply what a command-line denial needs: `SPEND_LIMIT_INCREASE_REQUEST_ID` for the pending request and `ANTHROPIC_API_KEY` for authorization. With both set, this command denies the request:

```bash
curl https://api.anthropic.com/v1/organizations/spend_limit_increase_requests/$SPEND_LIMIT_INCREASE_REQUEST_ID/deny \
    -H 'Content-Type: application/json' \
    -H 'anthropic-version: 2026-10-21' \
    -H "Authorization: Bearer $ANTHROPIC_API_KEY" \
    -d '{}'
```

A caller may omit the `anthropic-version` line, since that header is not required here. The body `{}` leaves `suppress_notification` unset, so Anthropic emails the requester. The Claude API endpoint being called is Deny Spend Limit Increase Request.